**Turning on async tools for Managed Agents in Go: is it just `anthropic.Bool(true)`?**

It isn't a boolean. In the Go SDK, `AsyncTools` is a field of `anthropic.BetaSessionNewParams`, so you set it when starting a Claude Managed Agents session, and its type is the union `anthropic.BetaManagedAgentsSessionAsyncToolsParamsUnion`. To enable async tools, point `OfEnabled` at an empty `anthropic.BetaManagedAgentsSessionAsyncToolsEnabledParams`:

```go
session, err := client.Beta.Sessions.New(ctx, anthropic.BetaSessionNewParams{
    Agent:         anthropic.BetaSessionNewParamsAgentUnion{OfString: anthropic.String(agent.ID)},
    EnvironmentID: environment.ID,
    AsyncTools: anthropic.BetaManagedAgentsSessionAsyncToolsParamsUnion{
        OfEnabled: &anthropic.BetaManagedAgentsSessionAsyncToolsEnabledParams{},
    },
})
if err != nil {
    panic(err)
}
```

The `agent` and `environment` values here are an agent and an environment that were created before this call.